**Q: Deciding whether to enable the web search tool for a Claude Opus 5.6 app that carries Anthropic's medication dosing block. What's the trade-off for dose questions?**

The medication dosing block, the `<medical_guidance>` system prompt text that makes Claude source a child's over-the-counter dose from the product label, leads to two different outcomes.

With web search, such as the web search tool, Claude Opus 5.6 checks the label before it answers. You pay for that in added latency and search costs.

Without web search, Claude Opus 5.6 does not give a dose. It directs the person to the dosing chart on the label, a pharmacist, or the child's doctor.

Leaving search off therefore avoids the delay and the search costs, but parents get a referral in place of a number. The block does not let recall from memory stand in for the label.